To show which parts of the "Ship Your First Managed Agent" workshop are switched on, the dashboard relies on the unfinished stubs in `agent.py` still raising `NotImplementedError`. Claude Code is therefore told to leave later stubs alone even when it can see them and they look easy. It handles a single part per request, works in order, tackles any unfinished earlier part first while telling the participant, and then stops. Only an explicit ask for all of it, like "build everything", changes that. These rules are written in the workshop's CLAUDE.md.